# Timeline of a Fictional Incident: INC-2028 in Anthropic's On-Call Kit

Anthropic's On-Call Kit, published on GitHub as `anthropics/oncall-kit`, includes the file `test-fixtures/corpus/threads/INC-2028.md`. It is an incident thread, a chat-style log of someone responding to an alert. Its heading reads "INC-2028 — 2026-06-24 (FICTIONAL — test fixture)". The engineer, the date and the technical details are invented, and the thread does not record a real outage.

The made-up continuous integration (CI) incident unfolds in this order:

1. **Alert.** At 08:10 on 2026-06-24, `alerts-bot` reports that `runner-orphans` is firing and points to #ci-alerts.
2. **Pickup.** A fictional on-call engineer, Dan Kovac, answers "on it."
3. **Investigation.** He lists `runner.available` by pool, the autoscaler logs and a command marked read-only:

```
kubectl get nodes | grep NotReady
```

4. **Version check.** He compares node image and driver versions against the last known good ones.
5. **Root cause.** He writes "orphaned agents after spot reclaim."
6. **Fix.** The fix is recorded in one word: "reaped."
7. **Resolution.** In a message stamped +14m, he reports "metrics back to baseline" and resolves the incident.

The thread runs to seven messages, one from the bot and six from the engineer. It closes only after the metrics have recovered.

The On-Call Kit itself puts Claude in a team's incident channel, where it investigates alerts and posts a first-pass diagnosis with a link behind every claim. Anthropic describes the repository as a reference implementation that is not maintained and not accepting contributions. The INC-2028 file carries an Anthropic PBC 2026 copyright notice and the Apache-2.0 license identifier.